`error C2065: 'YUVRawDataI420': undeclared identifier` can occur when building against the Zoom Video SDK for Windows. The Zoom plugin's Build Errors Guide traces it to the class `YUVRawDataI420` being only forward-declared in some headers, meaning that those headers name the class without defining it. Including the raw data definition header fixes the error:

```cpp
#include "zoom_sdk_raw_data_def.h"
```